**`client.beta.sessions.events.tool_runner`**

`client.beta.sessions.events.tool_runner` creates the session tool runner, a helper in the Anthropic Python SDK's `beta` namespace for Claude Managed Agents. It does three jobs: it executes the custom tool calls that are allowed, sends their results to the session, and reconnects. Custom tools are those declared on the agent with `"type": "custom"`. The runner receives the session ID and the Python functions that implement them.

```python
client = AsyncAnthropic()
runner = client.beta.sessions.events.tool_runner(session.id, tools=[run_tests], max_idle=None)
```